A real-estate listing tool writes property blurbs with Claude through Amazon Bedrock. Some calls started failing on Tuesday, and the developer is unsure whether to write to Anthropic or to AWS. Her error handler records only the word "failed".

Support for Claude in Amazon Bedrock, the Messages API on the `bedrock-mantle` endpoint, comes from AWS. She should contact AWS Support or her AWS account team. The service runs on AWS-managed infrastructure, and Anthropic personnel have no access to the inference infrastructure.

Two items belong in the report: the AWS account ID, and the `request-id` from any failed API responses. Her handler throws the second one away, so the first change is to record `request-id` whenever a response fails. The next failures will then supply the values to include when she opens the case.